Two setups remain in contention for a sports-recap writer on the Claude API after a sweep of model, effort and thinking. The developer tried her bundles of speed changes on the front-runner only, with results scattered over several files and per-message effort values copied from her original setup.

In a measured latency search, which compares many changes on an eval, each combination (a set of changes switched on together) runs on every configuration carried forward from that sweep. A change measured on one model is only an estimate on another, so neither setup can borrow the other's numbers. All results go into one table. Per-message effort is reset to the levels that each configuration itself accepts. She reruns the bundles on both setups, adjusts the effort values for each, and compares the rows side by side.